Lucia, a site reliability engineer, follows a Claude Code session in her trace viewer. She can see that a tool ran just before things went wrong, but not what the tool returned, so she reruns commands by hand to guess.

Setting `OTEL_LOG_TOOL_CONTENT` to `1` makes Claude Code include tool content in the `tool.output` OpenTelemetry span event. It requires tracing, so tracing has to be on as well.

```bash
export OTEL_LOG_TOOL_CONTENT="1"
claude
```

The variable is disabled by default to protect sensitive data. It covers the `tool.output` span event, while span attributes carry tool content under their own separate gates. Lucia can set it in her shell, user settings, or managed settings. Claude Code ignores it in project and local settings, apart from off values, so committing `1` to a repository's settings would not turn it on.